Dario is coding a nutrition tool for a gym. He crams each athlete's details and his requirements into one long sentence for Claude, and the result is hard to maintain.

A cleaner layout appears in the improved meal planning prompt from the Claude with Google Cloud's Vertex AI course. It states the task first, lists the inputs through placeholders that interpolate values from `prompt_inputs`, and ends with a numbered "Guidelines:" list of qualities the output should have:

```
Generate a one-day meal plan for an athlete that meets their dietary restrictions.

- Height: {prompt_inputs["height"]}
- Weight: {prompt_inputs["weight"]}
- Goal: {prompt_inputs["goal"]}
- Dietary restrictions: {prompt_inputs["restrictions"]}

Guidelines:
1. Include accurate daily calorie amount
2. Show protein, fat, and carb amounts
3. Specify when to eat each meal
4. Use only foods that fit restrictions
5. List all portion sizes in grams
6. Keep budget-friendly if mentioned
```

Only the four interpolated values change from athlete to athlete, while the task and guidelines stay fixed.